An organization that reaches Claude through Amazon Bedrock, Microsoft Foundry, Google Cloud's Agent Platform, an LLM gateway, or a Claude API key may want the desktop app to use that access. The standard sign-in for the Claude desktop app, including the beta Linux version, is a claude.ai subscription or SSO. Running the app on one of those other options instead falls under Claude Desktop on 3P.